# A conversation about letting sandbox code call a Claude API tool

Two developers were looking at a user-defined tool named `get_exchange_rate` in a Claude API application that also uses the code execution tool.

**Ines:** The definition has no `allowed_callers` at all. Who can call it?

**Marek:** The model. When the array is absent, the API behaves as if it said `"direct"`, meaning Claude invokes the tool with a `tool_use` block.

**Ines:** I want code in the sandbox to call it in a loop over currencies.

**Marek:** That's programmatic tool calling. Add a code execution caller, and code in a `code_execution_20260120` or later sandbox can invoke the tool. The values combine, so both routes can stay open:

```json
"allowed_callers": ["direct", "code_execution_20260120"]
```

**Ines:** Suppose I prefer that the calls come from code only.

**Marek:** Drop `"direct"`. This version guides Claude to use the tool just from within code execution:

```json
"allowed_callers": ["code_execution_20260120"]
```

**Ines:** Is there anything in the definition that conflicts with it?

**Marek:** One thing. You have `strict: true` on this tool, and a user-defined tool with that setting can't list a code execution caller. You choose one or the other.

**Ines:** With both routes open, how does my handler tell them apart?

**Marek:** The `tool_use` block in the response has a `caller` field identifying who made the call. Sandbox calls are tagged `code_execution_20260120` every time. You see that tag even if the request declared `code_execution_20260521`, so don't read it as the version you sent.